Marta writes software for a tutoring company and is adding video lessons to its Windows app. Her first compile fails with a complaint about a basic integer type, even though her own code never mentions it:

```
error C2039: 'uint32_t': is not a member of 'std'
```

The Build Errors Guide in the Zoom plugin, part of Anthropic's knowledge-work-plugins repository, explains the cause: the headers of the Zoom Video SDK for Windows use `uint32_t` without including `<cstdint>`, the standard header that provides that type.

Her fix is to add `#include <cstdint>` before any SDK header. It goes right after `<windows.h>`, which the guide says must stay first:

```cpp
#include <windows.h>
#include <cstdint>      // Add this!
#include "zoom_video_sdk_api.h"
```